**Briefing for Recruiters and HR Teams: Darwinbox in Claude**

**Subject.** Darwinbox's MCP server, listed in the Claude marketplace, connects Claude to the Darwinbox HR platform through named tools. The listing describes the access as secure and permission-aware. Recruitment and Onboarding are two of the areas it spans, and the others are Leave, Attendance, Expenses, Helpdesk, Performance, Talent and Payroll self-service.

**Hiring work covered.** According to the listing, recruiters and HR teams can search for candidates and move them through the pipeline. They can also schedule interviews, submit feedback and trigger offers, and they can run onboarding end to end.

**Tools to recognize.** The recruitment and onboarding tools in the listing include these names, grouped here by their wording:

- Candidate and shortlist tools: `darwinbox_add_candidate_form`, `darwinbox_add_candidate_tags`, `darwinbox_are_shortlist_screen_enabled` and `darwinbox_blacklist_candidates`.
- Assignment tools: `darwinbox_assign_recruiter`, `darwinbox_assign_buddy`, `darwinbox_assign_manager`, `darwinbox_assign_onboarding_spoc` and `darwinbox_assign_verification`.
- Activation: `darwinbox_activate_employee`.

**Confirmation step.** The listing states that write actions follow a review-then-submit flow. Before anything is filed, Claude presents the details and asks the user to confirm. A recruiter submitting interview feedback or triggering an offer should expect to see the details and a request for confirmation first.

**Whose permissions apply.** Actions run as the person who is signed in, using the Darwinbox role permissions that person already has. What a recruiter can see or change through Claude is limited to what the same recruiter can already see or change in Darwinbox.